**Q: Claude built me a flowchart as an artifact and it looks great, but my teammates want to edit it and drop it into our docs. Is it stuck inside Claude?**

It isn't stuck. With a connector such as Mermaid Chart, Claude can convert the artifact, meaning the diagram it created in your conversation, into Mermaid.js, an editable format. It can also generate a shareable link to an editable playground and give you the raw Mermaid code, which you can embed in docs or export to other platforms. A follow-up like this asks for all of it:

```
Can you convert this artifact flowchart to Mermaid.js format using the Mermaid Chart connector? I'd like an editable playground link to share with my team and the raw Mermaid code so we can embed it in our docs or export to other platforms.
```